Separate runs of a caching demonstration should not share a Claude API prompt cache. To keep them apart, the text marked with `cache_control` begins with a value that differs from run to run, ahead of the SQLite source code. In the Python notebook on speculative prompt caching that the Claude Cookbook published on May 15, 2025, this value is the current date and time, written after the label `Current time:` and formatted down to the second.

```python
datetime.datetime.now().strftime("%Y-%m-%d %H:%M:%S")
```